**Dispatcher certificate renewal in self-hosted Claude Managed Agents**

The dispatcher's certificate in a self-hosted Claude Managed Agents install on Kubernetes is renewed by repeating part of the installation. Return to the install step named "Create the sandboxes' namespace and certificate," and run its `openssl` command again along with the two `kubectl` commands that follow it. Then restart the dispatcher, the component that gives each session a sandbox pod:

```bash
kubectl -n cma rollout restart deployment/cma-dispatcher
```

The certificate is valid for 825 days, so do this before that period ends.